Anthropic's earnings-analysis skill, included in the earnings-reviewer agent plugin of the anthropics/financial-services repository, opens the tips in its best-practices guide with "Speed matters". An earnings update, the report written after a company announces quarterly results, should be published 24-48 hours after earnings rather than days later. Among its common mistakes the guide lists "Too slow", explaining that publishing 5 or more days after earnings loses relevance.